Hana, a mobile developer, gets a note that the remote machine she created from Claude Desktop for Claude Code will be deleted on Friday. She wonders whether she has to do anything.

She does, because Desktop can connect automatically to machines made by an `sshHostCommands` entry, the setting behind items such as **Create Dev box**. Before deletion, each user follows four steps:

1. In the sidebar, archive every session whose details panel shows the machine's host, and leave those sessions archived.
2. If it is the newest machine that the entry created, create another machine or remove the entry. An administrator removes an entry that they deployed.
3. Delete any remaining SSH connection to the machine in Desktop, or remove the connection's `sshConfigs` entry, the setting that defines saved connections.
4. Quit and reopen Desktop, which closes its connection to the machine.